**Claude Desktop crashed on my machine a few times last week. How do I get rid of whatever it left behind? We're on the 3P deployment.**

Claude Desktop on third-party (3P) can leave two kinds of crash leftovers in its application-data directory: crash dumps and unsent crash reports. Clear them in this order:

1. Quit Claude Desktop.
2. Delete the `sentry/queue/` folder, which holds the unsent crash reports.
3. Delete the `.dmp` files under `Crashpad/`, `Crashpad-local/`, and `Crashpad-log/`.

The cleanup is worth doing because a dump isn't encrypted and can hold conversation text or a credential. On Windows, these steps cover the app's own dumps. Windows Error Reporting can make separate dumps of the app's memory, and Windows can keep those elsewhere on the device.